**"Adaptive thinking" is just a rebrand of "extended thinking", isn't it?**

They are two separate modes, and they differ in who sets the amount of thinking. With adaptive thinking, the model decides how much to think, and you influence it through the effort parameter. Claude Sonnet 5 works this way, with adaptive thinking on by default and effort defaulting to `high` on the Claude API. Extended thinking is the manual mode found on earlier models, where the control is `budget_tokens`. So when you read about `budget_tokens`, you're reading about extended thinking on older models. When you tune Claude Sonnet 5, the control to reach for is `effort`.